**One template for allow and block entries in Claude Tag: can `ports` always be `null`?**

*My generator emits the same `match` object for both kinds and only swaps the action.*

Split the template, because `"ports": null` is valid only on a block entry, where it means every port. An allow entry's ports must be a list.

In the Claude Tag API (beta, Claude Enterprise organizations only), `ports` holds numbers from 1 to 65,535. Omitting the field when you add a domain entry works for both kinds, with different results: an allow entry gets `443` and a block entry gets every port.

```json
{
  "match": {"hosts": ["api.example.com"], "ports": [443]},
  "action": {"type": "allow"}
}
```

In an environment that Anthropic hosts, an allow entry can't give Claude HTTPS access on a port other than 443.